Brew-day notes at a craft brewery are typed on a phone, and a PHP 8 app has Claude convert them into batch records. The developer keeps a handwritten JSON Schema beside the PHP class, and the two drift apart.

The Claude PHP SDK makes the second copy unnecessary. For structured outputs, which constrain Claude's reply to a JSON Schema, it infers the schema from native PHP 8 property types.

```php
use Anthropic\Lib\Concerns\StructuredOutputModelTrait;
use Anthropic\Lib\Contracts\StructuredOutputModel;

class Tank implements StructuredOutputModel { use StructuredOutputModelTrait; public string $label; }

class Batch implements StructuredOutputModel
{
    use StructuredOutputModelTrait;

    public string $style;
    public int $liters;
    public float $gravity;
    public bool $dryHopped;
    public array $hops;
    public Tank $tank;
}
```

In order, these map to `"string"`, `"integer"`, `"number"`, `"boolean"` and `"array"`. `$tank` becomes a nested object because `Tank` implements `StructuredOutputModel`. `$hops` carries no `items` schema, since arrays of scalars stay unconstrained.